# Security briefing: formula injection in integration tracker spreadsheets

**Subject.** The integration-management skill of Anthropic's corporate-legal plugin (claude-for-legal repository) can export its post-closing M&A tracker. It presents that export as the shareable format, fit for outside counsel, corporate development or a board integration update. The skill also sets a rule for every cell that Claude writes in Excel, Sheets or CSV output.

**Threat.** Formula injection occurs when text placed in a cell is run as a formula. The skill treats counterparty-sourced text as attacker-controlled, and lists contract quotes, party names, registered agent data and exports from contract lifecycle management (CLM) systems. A cell that begins with `=`, `+`, `-`, `@`, or certain whitespace characters such as a tab or line break, will be interpreted as a formula or will break the row structure.

**Control.** Claude must neutralize the risk before the cell is written:

- Put a single quote in front of the content. Written as `'=SUM(A1:A10)`, the cell displays `=SUM(A1:A10)` as text and does not execute it.
- In CSV, also escape embedded commas, double quotes and newlines using RFC 4180 quoting.

**Scope.** The rule covers every cell holding text that came from a document, a tool result or a user paste. Column headers under the writer's control and values the writer computes are considered safe.

**Standing.** The skill says, "This is not optional." Its reason is that a spreadsheet which triggers a macro, or exfiltrates data via DDE (Dynamic Data Exchange), when the user opens it in Excel amounts to a supply-chain attack on that user.